`resources/directory/read`, the directory listing method of SEP-2640 (the Model Context Protocol Skills Extension, Final, created 2026-04-23), paginates the same way as `resources/list`. Besides the directory's `uri`, the request accepts an optional `cursor` parameter. If a result includes `nextCursor`, the client sends that value back as `cursor` in its next request to get the following page of children.